Neither "obvious" nor "non-obvious" is a permitted conclusion in Anthropic's first-pass invention screen; the instruction is only to flag matters for further investigation, because the step is not a § 103 analysis. The question it poses is whether a POSA, short for a person of ordinary skill in the art, would have reached the same combination from what is already known. This is the obviousness screen, second in order within the invention-intake skill of the claude-for-legal ip-legal plugin.